A developer is porting a warehouse-inventory agent's worker from Python to Go. The Python version passes `memory_sync_deletions="log_only"`. She needs the Go equivalent, and she wonders what happens if she leaves the setting out.

In Claude Managed Agents self-hosted sandboxes (beta), this setting governs whether files removed in the sandbox are also removed from the memory store that Anthropic holds. The Go SDK exposes it as the `MemorySyncDeletions` field of `environments.EnvironmentWorkerOptions`, with constants for enabled, log-only and disabled.

```go
environments.EnvironmentWorkerOptions{
    Workdir:             "/workspace",
    MemorySyncDeletions: environments.MemorySyncDeletionsLogOnly,
}
```

Log-only runs the deletion checks and merely logs the result. `environments.MemorySyncDeletionsEnabled` is the zero value, so omitting the field turns real deletions on: a file leaves the store once a later sync confirms it is still gone. The port must therefore set the field explicitly to keep the Python behavior. The disabled constant never deletes from the store.